**We run Claude Opus 4.5 with a custom `top_p`, plus some older models on Bedrock. How long can that setup last?**

On API version `2023-06-01`, Claude Opus 4.5 accepts `temperature`, `top_p` and `top_k` until it retires on 2027-01-22. The rest of the Claude 4.6 / 4.5 line accepts them as well: Opus 4.6, Sonnet 4.6 and Haiku 4.5.

Older models that Amazon Bedrock and Google Cloud Vertex AI still serve also take the three parameters. Those platforms set their own retirement schedules, so check with Bedrock for the dates that apply to your older models.

All of this holds only for `2023-06-01`; version `2026-10-21` rejects the three on every model. If you call from the `anthropic` Python SDK 1.x, the keyword arguments are gone, and the value has to travel in `extra_body`.